**We're self-hosting on-prem, so the model runs in our data center too, right?**

It doesn't. With self-hosted Claude Managed Agents you host the service and the sandboxes, while the model runs at Anthropic or at a provider that you choose. The default inference provider is the Claude API. Unless you configure another one, each model call sends the conversation so far, tool inputs and tool results included, out of your network to the Claude API. The other providers you can direct model calls to are Amazon Bedrock, Claude Models on Google Cloud (Google managed), Microsoft Foundry, or your own model gateway. Whichever you pick receives the conversation on each model call.